OpenTelemetry support in Claude Cowork was expanded on April 9, 2026. OpenTelemetry is an observability standard, and Cowork uses it to emit events for tool and connector calls, files read or modified, skills used, and whether each AI-initiated action was approved manually or automatically. The feature is available on Team and Enterprise plans, and admins configure it from the admin console.